**Does rerunning tunnel setup replace the CA in `data/`?**

A CA that is already in `data/` is kept when the setup component of a Claude Enterprise MCP tunnel runs on Docker Compose. After a failed run, leave that directory alone, correct the setup error, and repeat the command. Read the Owner's token with `read -rs API_TOKEN`, export it, and run `docker compose run --rm -T -e API_TOKEN setup </dev/null` from the deployment directory. A good run leaves a CA and the proxy's server certificate in `data/` and logs `init completed successfully` last. This is the "Setup token" option, which relies on the beta tunnel certificate API.